# Troubleshooting Claude Tag: the Slack workspace refuses your Claude account

**Symptom.** You're linking your Claude account to Claude Tag in Slack. After you select **Connect Claude account** and sign in, the browser page refuses the connection and names an organization mismatch. A DM from Claude follows, titled **This workspace is connected to a different Claude organization**.

**Cause.** The Slack workspace is paired with one Claude organization, and the account you signed in with belongs to another one. Claude refuses the connection and leaves nothing connected. The mismatch can be an accident, because the connect flow picks up whichever Claude account your browser is already signed in to, and that may not be the account you intended.

**Fix.** Connect an account from the organization the workspace is paired with:

1. Sign out at claude.ai if the browser is signed in to a different Claude account.
2. Send a DM to `@Claude` in Slack.
3. Select **Connect Claude account**.
4. Sign in with an account that belongs to the paired organization.

These steps match your account to the existing pairing. If you want the workspace to use your own Claude organization instead, ask a Slack workspace admin.

**Variation on Slack Enterprise Grid.** A workspace can be covered by an Enterprise Grid pairing rather than paired on its own. In that case the DM carries a different title, **This workspace isn't set up for your Claude organization yet**. It also tells you that a Slack admin of the workspace can run `@Claude connect` to pair that one workspace with your organization.